**Worked example: reading tag and profile values in usage rows**

An analyst queries the Claude API's beta endpoint `GET /v1/organizations/analytics/usage` (Get Token Usage By Dimension) with a key that has the `read:analytics` scope. An Admin API key also works, and organizations with HIPAA readiness enabled cannot use the endpoint.

*First report: by cost code.* With the `cost_code` tag in `group_by[]`, each row's `group.tags` nests the value under the tag's namespace. Two rows carry these values:

```json
{"claude_project": {"cost_code": "CC4410"}}
```

```json
{"claude_project": {"cost_code": null}}
```

The first row is usage tagged CC4410. The second is usage that has no value for that key. Had no tag been in `group_by[]`, `tags` itself would be null. Tag keys match ignoring case, so the key in a row can differ in case from the key that was sent, and the analyst compares keys without regard to case.

*Second report: a tag under `claude_apps`.* One row shows a value that starts with `anthropic:unknown`. In this namespace, a value that isn't one of the key's values appears as `anthropic:unknown:<id>`, where `<id>` is the value's ID, or as plain `anthropic:unknown` when the value has no ID. The analyst can filter on either label to isolate that usage.

*Third report: by user profile.* Adding `group_by[]=user_profile_id` fills `group.user_profile_id` with a tagged ID such as `uprof_01M33NeYUQK2WV9PpYcsPHLi`. A null here is usage that named no profile.

Merging the first and third reports would add limits. Grouping by a Project tag together with another dimension needs daily buckets or none, an `ending_at`, and a range of at most 3 days, and a parent organization's API key can't group by a Project tag.